When `make demo` halts with `no audit log for sesn_...` in the claude-quickstarts `openshell-policy/` demo, the audit collector is either not running or pointed at a different gateway. The demo needs three processes alive in separate terminals: the dispatcher, whose healthy output finishes on `polling env=env_...`, the reviewer, and the audit collector. They start with `make dispatcher`, `make reviewer` and `make audit`. Before them, the gateway must have proposals turned on and auto-approval turned off, and this demo's image must be layered on the `openshell/` image, which is the work of `make openshell-settings && make image`.